`status` is a typed field on `Anthropic.APIError`, the parent of the exception classes in the Claude TypeScript SDK. Because `Anthropic.BadRequestError`, `Anthropic.RateLimitError` and the rest extend that parent, they also pass an `instanceof Anthropic.APIError` test. Checks therefore run from most specific to least specific, and the parent comes last as a catch-all that logs `error.status` with `error.message`.

```typescript
function report(error: unknown) {
  if (error instanceof Anthropic.RateLimitError) {
    console.error("Rate limited - retry later");
  } else if (error instanceof Anthropic.APIError) {
    console.error(`API error ${error.status}:`, error.message);
  }
}
```